Risky tools, such as a deploy or a payment, need extra care alongside async tools on the Claude Messages API. On Claude Opus 4.8 and newer models, Claude keeps working after a slow call is answered with `status: "running"`, so it can call the risky tool before an approval or a check has passed. The application's own code has to enforce any approval or check that the step requires. Safe handling of tool output matters most for tools of this kind.